Sometimes an error message isn't enough to explain why the Claude API refused a request built in Go, and the full HTTP traffic is needed. The Anthropic Go SDK can print either side in serialized form from the API error value. Once `errors.As` has filled an `*anthropic.Error`, call `DumpRequest(true)` for the outgoing half and `DumpResponse(true)` for the reply, converting each result to a string.

```go
if err != nil {
	var apierr *anthropic.Error
	if errors.As(err, &apierr) {
		println("sent:", string(apierr.DumpRequest(true)))
		println("received:", string(apierr.DumpResponse(true)))
	}
}
```